Claude artifact sharing has sign-in requirements that depend on how the artifact was shared. People sign in to Claude to open an artifact shared with them or with an organization, and one shared with everyone in an organization (Team and Enterprise plans) opens only for people signed in to that organization. Most artifacts set to "Anyone with the link" need no Claude account or sign-in. Docs and sheets are exceptions: they open only for signed-in people, who can only view them. Some other artifacts reveal part or all of their content only after sign-in. Legacy artifacts follow separate rules.